**Black backgrounds after converting a web chart to RGB**

Web charts often have transparent backgrounds, and calling Pillow's `.convert("RGB")` alone turns that transparency black before the image is encoded for Claude. Compositing onto white prevents it. Convert to RGBA, create a white RGB canvas of equal size, and paste the image onto the canvas through its alpha channel:

```python
from PIL import Image as PILImage

rgba = image.convert("RGBA")
background = PILImage.new("RGB", rgba.size, "white")
background.paste(rgba, mask=rgba.getchannel("A"))
```

The Claude Cookbook's Python zoom tool applies these steps to every non-RGB image inside its base64 encoding function, `pil_to_base64()`.